An SSH host administrator who needs to match helper version `87375cc7c944eb9d45c8d9267edc70a4b4827961` to a Claude Desktop release will find it listed for two builds dated 2026-11-13: v5.11492.2 and v5.11492.5. Those builds differed in the Claude Code version that they carried. Claude Code 2.1.321 came with v5.11492.2, as it had with v5.11492.0 on 2026-11-12, and Claude Code 2.1.325 arrived with v5.11492.5.